Functionality and server features may change over time for people who use Claude with RingCentral Team Chat, with community and user feedback named as what shapes those changes. That warning appears on the Claude marketplace listing for a connector that is still in its Beta stage while its features are refined and feedback is collected. The connector in question is the RingCentral Chat plugin.